A governance playbook, a risk model and a peer benchmark are the resources that Anthropic says chief information security officers often lack when a request to approve agentic AI arrives. The use cases are also new: by Anthropic's account, they did not exist six months before. This description of the CISO's situation introduces the on-demand webinar "Secure the Advantage: A CISO's Guide to Agentic AI".